**Claude Fable 5.2 pricing**

Claude Fable 5.2 (`claude-fable-5-2`) is priced at $8 USD per million input tokens and $40 USD per million output tokens. Both rates are lower than those of Claude Fable 5.1 (`claude-fable-5-1`), which charges $10 USD per million input tokens and $50 USD per million output tokens. Each token therefore costs less after a migration from Claude Fable 5.1 to Claude Fable 5.2, on the input side and on the output side.